**What is the "Slop Test" that comes with Anthropic's small-business plugin?**

The Slop Test is a reference file, `reference/slop_test.md`, belonging to the outreach-composer skill in Anthropic's small-business plugin, which lives in the GitHub repository anthropics/knowledge-work-plugins. It instructs Claude to run every outreach draft through the test before the business owner sees it. The file collects the specific patterns that make copy read as machine-written, including stock openers, filler phrases and structural habits. Its stated reason for checking first is that owners recognize all of these patterns instantly, since their own inboxes are full of them.